Insight Health, Tennr, and Medallion all started with Claude Tag in the same place, according to Anthropic's September 14, 2026 article "How healthcare organizations use Claude Tag." They began in engineering, product, ops, or recruiting channels, with one or two connectors. Work took place in open threads rather than DMs (direct messages) so that the whole team could review it and pick up context. Claude Tag, in beta, brings Claude into Slack as a teammate.